**Claude got a file path instead of seeing my image**

*I thought any image my Agent SDK tool returns gets shown to Claude. One of ours came through as a path string. Why?*

Only four formats are passed along as visual input. When a Claude Agent SDK custom tool returns a PNG, JPEG, GIF, or WebP image, Claude sees the picture. Any other image type is written to disk, and Claude is given the saved file's path as text in its place.

A path string therefore points to an image outside those four formats. If Claude needs to look at the picture, have the handler return it as PNG, JPEG, GIF, or WebP.